**MCP tunnels: limit per organization**

MCP tunnels on Claude Platform (research preview) route traffic to MCP servers in your private network, and an organization can have up to 10 of them active. Each tunnel belongs to a single workspace, but the limit is stated for the organization. One tunnel can route to one or more MCP servers.